**Q: Am I right that the progression box in a `k12-check-for-understanding` guide is where I'd learn why some answers send a student back to an earlier grade's content?**

Yes. The "Progression & coherence context" callout in the teacher guide of Anthropic's `k12-check-for-understanding` skill runs 2–3 sentences and covers three points. It says what prerequisite understanding the check assumes. It says what makes the standard's demand distinctive at this grade. It then explains how that decides whether a response routes prior-grade or on-grade, that is, toward earlier content or toward work within the current grade.

In the HTML template, the callout is the `<div class="progression-ctx">` element, placed after the Focus callout and before the items.